A travel booking startup deleted its old Anthropic organization, created a new one, and pointed it at the same Amazon S3 setup. **Test setup** in the Claude Console fails with a single check that begins "Another organization's External Storage", which puzzles the developer because the old organization is gone.

In Enterprise Frontier Safeguards (EFS, in beta), customer-owned storage keeps Sealed Safety Data in the customer's bucket, and an External Storage is Anthropic's record of that bucket. The check fails in two situations: a different Anthropic organization has used part of this setup, or a different AWS account is using the bucket name. Storage destinations that belonged to a deleted organization can count too, which fits the startup's case. If redeploying the dialog's file for this bucket doesn't pass, the fix is a new bucket name with its own key and roles.